A freelancer is quoting a fixed-price support contract for a veterinary clinic's appointment assistant. The contract ends on September 30, 2027, and he needs to know whether the model behind the assistant could be withdrawn before then, which would force unpaid rework.

The availability dates for Claude Opus 5.6 (Claude API model ID `claude-opus-5-6`) answer this. The model was released on December 21, 2026, with the status Active (latest). Its retirement is set for not sooner than December 21, 2027, one year after release and almost three months after his contract ends.

The wording "not sooner than" gives the earliest possible retirement date, not a scheduled shutdown day. The freelancer can leave retirement-driven migration out of this contract, but a renewal that runs past December 21, 2027 is not covered by that commitment.